# Worked example: a Claude Code session seen on the desk pet

This walk-through follows the example ESP32 desk pet from Anthropic's claude-desktop-buddy repository through one stretch of work. The pet runs on an M5StickC Plus, called the stick, and talks to the Claude desktop app over Bluetooth Low Energy (BLE).

1. **Developer mode goes on.** A maker chooses **Help → Troubleshooting → Enable Developer Mode** in the desktop app. This step is required, because the BLE API is available only in developer mode. Anthropic intends the API for makers and developers, and it is not an officially supported product feature. The maker then pairs the stick through **Developer → Open Hardware Buddy…**.
2. **A session starts running.** The pet moves to `busy`, the state for actively running sessions, and is shown sweating and working.
3. **A permission prompt arrives.** With an approval pending, the pet switches to `attention`. It looks alert and the LED blinks.
4. **The maker answers quickly.** A press of button A on the front approves the request. The press came in under 5 seconds, so the pet enters `heart` and floating hearts appear.
5. **The token count earns a new level.** The pet levels up every 50K tokens, and the level up sets off `celebrate`, with confetti and bouncing.
6. **The maker shakes the stick.** With the approval prompt gone, the shake triggers `dizzy`, and the pet wobbles with spiral eyes.